Dmitri, an on-call engineer at a travel booking startup, wants his alerts to say why a file removal on the Claude API failed. His current workaround searches the whole response text for words like "disabled" or "hold", which is fragile.

The Claude API's Delete File endpoint (`DELETE /v1/files/{file_id}`) puts its specific error codes in a fixed place. The code is the value of `error.details.error_code` in the response body: inside `error`, then inside `details`, under the key `error_code`. Values such as `cmek_key_disabled` and `organization_on_hold` show up there, as do `cmek_key_network_blocked` and `claude_code_key_creator_not_member`, each with HTTP status 400.

He replaces the text search with code that parses the body, follows that path and copies the value into the alert. General HTTP errors remain possible too, so the alert still reports the status.